**Q: Our plugin version came back from the content scan with a warning. I figured anything short of a clean result blocks it from being served. Is that right?**

A `warn` assessment does not block it. For a Claude Enterprise organization with content scanning enabled, the Plugins API's Update Plugin endpoint (`POST /v1/organizations/plugins/{plugin_id}`) accepts a version whose `content_scan.assessment` is `warn`.

The refusals apply in these cases:

- `content_scan.status` is `errored`
- `content_scan.assessment` is `fail`
- `content_scan.assessment` is `unknown`

Each returns HTTP 400 with the `error_code` `scan_failed`, meaning the version did not pass its content scan and cannot be served. Note that `unknown` is treated the same way as `fail`.